An internal tools builder is sketching a two-screen dashboard on top of Zoom's quality product: one screen shows a list of interactions, and clicking a row opens the details of that one record. Two read operations in the Zoom Quality Management API match those screens, as listed in the `quality-management.md` reference of the Zoom plugin in Anthropic's knowledge-work-plugins repository.

```
GET https://api.zoom.us/v2/qm/interactions
GET https://api.zoom.us/v2/qm/interactions/{interactionId}
```

For the list screen, `GET /qm/interactions` lists interactions; its operation ID, the name that identifies the operation, is `ListInteractions`. For the detail screen, `GET /qm/interactions/{interactionId}` views an interaction's detail, with operation ID `InteractionDetail`, and `{interactionId}` is the placeholder for the chosen interaction's ID. Both belong to the Interactions tag, and both paths use the plural "interactions".